Measuring protein concentration by absorbance at 280 nm depends on tryptophan or tyrosine, and de novo helical designs often lack both, which makes the routine A280 measurement fail. Fixing this in the first design round is trivial, whereas finding it at expression is a nuisance. None of the 24 public reference proteins has the problem: each carries at least one Trp or Tyr, and the lowest computed value at 1 mg/ml is 0.23, for the anti-HER2 DARPin. The comparison and the advice come from the binder-gauntlet back-tests page in anthropics/life-sciences.